A designer at a music school hands Elena polished mockups for a branded lesson screen, with the school's own buttons and layout around the video. Elena's React Native app has not yet joined a Zoom meeting reliably. Should she build the branded screen now?

The Meeting SDK React Native preflight runbook in the Zoom plugin for Claude recommends waiting. Its wording is: "Choose default/full UI first, then move to custom UI after stable join/start." The condition for moving on is that joining a meeting and starting a meeting are both stable.

In practice, Elena keeps the default/full UI while she gets students joining and teachers starting lessons dependably. Once that holds, she begins on the custom UI from the mockups. The advice appears in the runbook's first step, on confirming the integration surface.